Short on test material, a developer at a furniture retailer suggests generating a few thousand made-up return requests to check the team's agent. It would take an afternoon, and it sounds like a clean way around the shortage.

Anthropic's forward deployed engineers caution against leaning on it. In their December 2026 article "How Anthropic's engineers turn ideas into AI agents," they acknowledge that synthetic data can sound like a good workaround, but advise against relying on it for agent evals beyond first prototypes, because good eval quality is hard to reach with it. The option they consider better is sanitized and masked historical data, which keeps the structure and messiness the agent will actually face. For the retailer, invented requests can serve the first prototype, while the evals that follow would draw on real past returns, sanitized and masked.